The `--callback-port` flag of Claude Code's `claude mcp add` command, which fixes the OAuth callback port for an HTTP or SSE Model Context Protocol (MCP) server, works in two setups. On its own, it is used with dynamic client registration, where Claude Code registers the OAuth client automatically:

```bash
claude mcp add --transport http --callback-port 8080 my-server https://mcp.example.com/mcp
```

Combined with `--client-id`, it is used with pre-configured credentials, meaning an OAuth app that you registered yourself through the server's developer portal.